# Worked Example: A Land-Sales Marketplace Built on Vibecode

Anthropic's Claude Platform case study of Vibecode mentions a user who built a marketplace app for land sales in Australia, with property listings and full transaction capabilities. That app is a convenient way to see how the platform divides work between the person and the model.

**The user's part.** Vibecode teaches people to design, build, and publish production-ready apps entirely from their phone through natural conversation with Claude. Someone building an app like the marketplace describes it in plain language and writes no code.

**Claude's part.** Behind the interface, Vibecode runs Claude Code programmatically as its complete engine. For apps on the platform, it generates the React Native/Expo front end, creates the backend (APIs, databases, and authentication), coordinates code across many files, and carries out tool-based workflows optimized for mobile interaction.

**Cost and time.** The case study's figures describe the platform in general, not this app in particular. Traditional mobile apps require $10,000 to $50,000 or more and months of work with development teams. With Claude, Vibecode cut the average development cost from $50,000 to $100 and shortened the path from idea to App Store publication from months to less than an hour.

**Other results.** A different user created a virtual sensory board for children with autism or sensory processing needs, turning their phone into an accessible therapeutic tool. Users have also produced wellness apps, internal business tools, AI-powered applications, health and fitness trackers, and retail platforms, each a category that previously required professional development teams.